**Is the `list_cost` I read off a Managed Agents session the same number the budget check uses?**

Close, but not identical. List cost is the session's spend at public list rates, and Claude Managed Agents (beta) enforces the budget against its exact, unrounded value. The `list_cost` figures that appear on the session and on its events are whole cents, rounded to the nearest cent. A reported figure can therefore sit up to half a cent above or below the precise amount behind enforcement.

Keep that half-cent tolerance in mind if your code compares reported `list_cost` with the cap, `max_list_cost`.